Where a short hostname appears decides how to handle it in a Docker Compose upgrade of self-hosted Claude Managed Agents from 0.17.0 or earlier. Most dot-free names for outside hosts simply give way to their fully qualified form. The exceptions are names like `proxy` found in an existing session's URL, a vault credential, or an `issuer_url`. They no longer resolve, but tokens and credentials rely on them, so keep them and add their addresses for `cma-server`, and for any `cma-egress` service, under `extra_hosts` in `docker-compose.yml`.